Enterprise Frontier Safeguards (EFS) objects don't always show up right away in a customer-held bucket. This holds on Claude Platform for Amazon S3 buckets and for Google Cloud Storage buckets alike: new objects can take some time to appear. The delay is one of four things that the company operating the linked workspace tells its customer to expect, alongside how Safety Cases are answered, how to ask for more time on one, and what Transcripts leave out.